`tool_uses()` and `add_message()` both need a cleanup step first when a Claude API response went through a server-side refusal fallback (beta), where a second model takes over from one that refused. In the beta Rust SDK, the thinking and tool calls located before the `fallback` block (`block.kind() == "fallback"`) are removed from `message.content` before either method is called, since the refusing model produced them. The `fallback` block itself is kept.

```rust
// after removing the thinking and tool calls ahead of the fallback block:
params = params.add_message(message);
```